Token usage for a Claude request that relies on MCP servers or on code execution becomes known from the Messages API response, in the `usage` object, and not from a count made in advance. The same holds for web search, web fetch and tool search. The reason is that `messages/count_tokens`, the token counting endpoint, returns `invalid_request_error` when it receives the MCP connector or a server tool. The advisor tool is the single server tool exempt from that error.